**A named, labeled vault in one Java call**

Say a developer wants a credential container for a user called Alice, readable by name and tagged with her ID `usr_abc123`. Claude Managed Agents (beta) calls that container a vault, and it stores MCP server credentials. One request in the Anthropic Java SDK sets both the name and the tag. The request class is `VaultCreateParams`, and the method that receives it is `client.beta().vaults().create`.

```java
var metadata = VaultCreateParams.Metadata.builder()
    .putAdditionalProperty("external_user_id", JsonValue.from("usr_abc123"))
    .build();

var vault = client.beta().vaults().create(VaultCreateParams.builder()
    .displayName("Alice")
    .metadata(metadata)
    .build());
System.out.println(vault.id()); // "vlt_01ABC..."
```